An IT administrator setting up Claude for Manufacturing against the company's NetSuite account expects Claude to read every table definition first. The plugin's onboarding skill tells Claude not to do that. On a real account the full metadata catalogue runs past 100k characters and includes hundreds of custom record types. Claude is instead told to check just the record types the plugin uses and to report each as present or absent, along with its custom fields.

If a query fails with a SuiteScript error, Claude reports the error together with the query that triggered it and marks that record type "not checked". It is never marked "absent".